The financial analysis core plugin comes first in the installation order for the financial services plugins in Cowork. Once the marketplace at `https://github.com/anthropics/financial-services` has been added, browse the available plugins and install the core, which provides shared tools and data connectors that the other plugins use. After that, install whichever add-on plugins match the workflow, such as investment banking, equity research, or private equity.